**Q: How much of Dust's code is written by AI, and what does that leave the engineers doing?**

At the time of Anthropic's case study, between 60% and 90% of code at Dust, the AI agent startup, was AI-written, depending on the engineer. That was up from roughly 30% in early 2025, and the transition happened in weeks instead of months. Co-founder and CTO Stanislas Polu described the effect on the job: "The role of an engineer at Dust is evolving from writing code to directing, reviewing, and orchestrating AI-generated output." More attention now goes to architecture, product judgment and quality. Polu also said the team was "still figuring out what it means to be a great engineer in this paradigm."